When no individual change looks malicious, an AI agent's behavior can deviate over time in ways that are hard to detect. The cause can be feedback from peer agents, or summaries, that slowly move the agent's goal weighting or stored knowledge. Anthropic's "Zero Trust for AI Agents" guide, in its treatment of memory and context poisoning, calls this gradual shift long-term memory drift.